**My eval logs five metrics. Does the hillclimb try to improve all of them at once?**

No, it works toward a single target. In the `/claude-api hillclimb` workflow for a Claude-powered app, the goal you choose names that target, and every other recorded metric becomes a guardrail. A guardrail is a constraint: the metric must not regress outside noise, but the loop makes no effort to improve it. Suppose you choose to raise accuracy and your eval also records `cost_usd` and `latency_s`. The rounds aim at accuracy, cost and latency are allowed to stay flat, and a change that worsens either one beyond noise violates a guardrail. If you want one of the other metrics to improve, make it the goal.